**Q: I'm building a little report of when our Claude API keys stop working, and some rows come back from the Admin API with a null date. Is data missing for those keys?**

Nothing is missing. Each API key that the Claude Admin API returns includes `expires_at`, the time the key expires, and the field is `null` for a key that has no expiration. Your report should show those rows as keys without an expiration. With the Python SDK:

```python
import anthropic

client = anthropic.Anthropic()

for api_key in client.organization.api_keys.list(limit=10, status="active"):
    if api_key.expires_at is None:
        print(f"{api_key.name}: no expiration")
    else:
        print(f"{api_key.name}: expires {api_key.expires_at}")
```

The `status="active"` filter limits the report to active keys.